Exactly one request per upload call lets the response from the Claude Plugins API describe the only attempt made. Users of the `ant` CLI cannot get this, since its retries cannot be disabled. SDK users can, by giving the uploading client a retry count of `0`. Go uses `option.WithMaxRetries()`, C# uses `MaxRetries`, Java uses `.maxRetries()`, and both PHP and TypeScript use `maxRetries`. Each is that language's form of the `max_retries` setting.